A retired engineer in his first year of law school has now missed the same parol evidence card twice. Flipping it a third time seems unlikely to help. The flashcards skill (`/law-student:flashcards`) in the law-student plugin of Anthropic's claude-for-legal repository has a rule for this case: a card that has been wrong two or more times is routed to `/law-student:socratic-drill`, the plugin's Socratic drilling skill, for verbal working-through.

The reason the skill gives is that flashcards aren't enough for concepts the student doesn't actually understand. Cards serve memorization, so repeated misses lead away from the deck and into talking the concept through. He can start that with the subject name:

```
/law-student:socratic-drill Contracts
```